Two backends power a wedding-planning app. One makes single Messages API calls to produce seating charts, and the other is a budget assistant built on Managed Agents. The developer has been copying the same house rules for vendor spreadsheets into both codebases.

Agent Skills suit this case. A Skill packages instructions, metadata and optional resources such as scripts, and Claude uses it automatically when relevant. Both APIs offer Skills, but each has its own setup.

- **Messages API:** list every Skill in `container.skills`, giving each one its `type` and `skill_id`. Add the code execution tool to the request as well, since the Skills run in its container.
- **Managed Agents:** attach skills in the agent's `skills` array, or load them from a GitHub repository mounted on the session.

The seating-chart code therefore fills in `container.skills`, and the budget assistant uses the `skills` array or a mounted repository.